Three results matter when Claude Cowork screens non-disclosure agreements: consistent screening, a clear outcome and brief output for counsel. Consistency comes from the phrase "each criterion in the playbook", which applies positions the team has already taken. The outcome is binary: "mark it cleared and route for signature" when everything passes, so no lawyer has to touch it, or "list only the exceptions" otherwise. Asking for a "one-line reason each" makes the list a scan rather than a memo and points counsel to the clause. These phrases form the core of the recommended NDA triage prompt.